Claude Opus 5.5 arrived together with a change to Claude's subscription plans: Anthropic raised the five-hour usage limits on the Pro, Max, Team, and seat-based Enterprise plans. A five-hour usage limit caps how much a subscriber can use Claude within a five-hour period. For Enterprise, the increase was stated for seat-based plans specifically, not for Enterprise plans in general.